Sealed Safety Data, as used in the Enterprise Frontier Safeguards (EFS) beta, has three ingredients: prompts, responses, and model reasoning. All of it is encrypted in Anthropic's format before it sits in the bucket in your cloud account, and owning that bucket doesn't let your team read the contents. EFS allows two kinds of encryption key for this data. Using your own key is the recommended option, and an Anthropic-managed key is the alternative.